**Q: Which setups block smart reports on Claude Enterprise?**

Three configurations currently rule them out. According to Anthropic's Claude changelog announcement of general availability, smart reports aren't currently available with customer-managed encryption keys, with a HIPAA configuration, or with a hybrid deployment. Smart reports are the Claude Enterprise feature that shows what a team gets done with Claude and what it costs. Zero data retention for Claude Code is a separate, narrower case: an organization with that setting can still get reports on chat and Cowork, but the reports can't cover Claude Code.